A budget monitor that watches only session-level signals can miss a cap in a multiagent Claude Managed Agents session. While any other thread is waiting on a tool ask, that ask takes priority over the cap at the session level. Without such an ask, a pause of the whole session yields a `session.status_idled` webhook and `stop_reason: budget_reached` on the stream's `session.status_idle` event. At the thread level, a child thread paused by the cap shows up as `session.thread_idled`.